**Eligibility check with a whole-application EFS profile**

*I assumed every Enterprise Frontier Safeguards setup had to go through the eligibility check. We're using one user profile for our whole application. Do we still need to run it and set the eligibility mark?*

You skip both the eligibility check and the eligibility mark on the whole-application path of Enterprise Frontier Safeguards (EFS) on Claude Platform. That path applies when you answer No to the question about your end users and you hold the key and bucket, so that a single user profile covers the entire application. Approval is still required, though: the one user profile has to be approved for your whole application, and its ID has to go on every request.